# Troubleshooting streamed requests in the Anthropic Ruby SDK

These entries apply to the `MessageStream` returned by `client.messages.stream` in the Anthropic Ruby SDK. That object is an `Enumerable` that emits events and accumulates messages, and it also exposes details of the HTTP response.

**My output stops partway through.**
Look for a `break` in the code that consumes the stream. Breaking out cancels the HTTP stream. A call to `stream.close` also ends it early, since `close` aborts the request. With neither of these, the HTTP stream is cancelled when its events are exhausted.

**I need to identify the request that produced a response.**
Read `stream.request_id`, which returns the `request-id` response header. To see the workspace, read `stream.workspace_id`, which returns the `anthropic-workspace-id` header.

**`request_id` or `workspace_id` is `nil`.**
Each method returns `nil` when its header is absent from the response. Code that logs or stores these values should accept `nil`.

**I want rate limit information.**
Use `stream.headers`. It returns the HTTP response headers of the streaming request, which give access to rate limit information, request IDs and other metadata.

**I want the HTTP status code.**
Call `stream.status`.

A diagnostic run that prints all of these, with `anthropic` as the client:

```ruby
stream = anthropic.messages.stream(
  max_tokens: 1024,
  messages: [{role: :user, content: "Say hello there!"}],
  model: :"claude-sonnet-5-6"
)

stream.text.each { |text| print(text) }
puts

puts("status: #{stream.status}")
puts("request: #{stream.request_id.inspect}")
puts("workspace: #{stream.workspace_id.inspect}")
puts("headers: #{stream.headers.inspect}")
```